The `agent` parameter on Claude Managed Agents session creation identifies the agent and determines which of its versions the session uses. A string shorthand such as `"agent_abc123"` selects the latest version. The pinned object form `{type: "agent", id, version}` selects one specific version. These TypeScript fragments show the two alternatives for the beta method `client.beta.sessions.create()`, where `agent` is the object returned by `client.beta.agents.create()`:

```ts
// latest version
agent: agent.id,

// pinned version
agent: { type: "agent", id: agent.id, version: agent.version },
```